**Q: How would I list organization rate limits for Claude on Google Cloud, the Anthropic managed kind? Not sure what URL or credential to use.**

For Google Cloud (Anthropic managed), call `claude.googleapis.com` and authenticate with a gcloud access token. The endpoint path `/v1/organizations/rate_limits` is appended after a prefix that names your project and ends in `claudeOrganization/invoke`:

```bash
curl https://claude.googleapis.com/v1/projects/$ANTHROPIC_GOOGLE_CLOUD_PROJECT/locations/global/claudeOrganization/invoke/v1/organizations/rate_limits \
    -H 'anthropic-version: 2026-10-21' \
    -H "Authorization: Bearer $(gcloud auth application-default print-access-token)"
```

Set `ANTHROPIC_GOOGLE_CLOUD_PROJECT` to your project; the location segment in this URL is `global`. The bearer token comes from running `gcloud auth application-default print-access-token` inline, so no Anthropic API key appears in the command. The request lists the Messages API rate limits for your organization.